# Blocking `rm -rf` while letting `rm file.txt` through to permissions

Telling a destructive deletion from a safer one takes a text search in a Claude Code `PreToolUse` hook script. Once `COMMAND=$(jq -er '.tool_input.command // ""')` has captured the shell command from stdin, this Bash branch decides:

```bash
if echo "$COMMAND" | grep -q 'rm -rf'; then
  jq -n '{
    hookSpecificOutput: {
      hookEventName: "PreToolUse",
      permissionDecision: "deny",
      permissionDecisionReason: "Destructive command blocked by hook"
    }
  }'
else
  exit 0  # no decision; normal permission flow applies
fi
```

Commands containing `rm -rf` are denied, whereas `rm file.txt` goes on to the normal permission flow undecided. This logic belongs to the macOS/Linux example script `.claude/hooks/block-rm.sh`.